A tech lead committed a full monitoring setup to his repository's project settings, expecting every teammate who cloned it to start reporting Claude Code usage. A week later the collector has received nothing.

Claude Code disregards part of that configuration. `CLAUDE_CODE_ENABLE_TELEMETRY`, along with the OpenTelemetry variables that turn on export, choose its destination, or capture content, is ignored in project and local settings, apart from off values. Those variables must be set in the shell, in user settings such as `~/.claude/settings.json`, or in managed settings.

The rest of his file is still useful. `OTEL_RESOURCE_ATTRIBUTES` and the export interval, timeout, and compression variables, for example `OTEL_METRIC_EXPORT_INTERVAL`, do apply from project and local settings. The fix is to split the setup: move the enabling, destination, and content-capture variables to the shell, user settings, or managed settings, and leave the resource attributes and interval in the repository.